**Console walkthrough: the clicks behind a manual MCP tunnel install**

Skipping programmatic access moves part of an MCP tunnel install into the Claude Console. MCP tunnels on Claude Platform are in research preview, and the Docker Compose path called "Without programmatic access" fits two situations: **Set up programmatic access** was left off when the tunnel was created, or you are doing local development and testing. Its compose file has no `setup` service. It defines `cloudflared` and `mcp-proxy`, plus the sample server if you append one. All of the Console work below happens on the tunnel detail page.

*First visit: collect two values.* Copy the **Domain** field, which looks like `abcd1234.tunnel.anthropic.com`. Next, click the eye icon beside **Token**, which fetches the tunnel token, and use the copy icon to take it. Store both in your shell:

```bash
export TUNNEL_DOMAIN=YOUR_TUNNEL_DOMAIN_HERE
export TUNNEL_TOKEN='eyJ...'
```

A host set up with programmatic access gets the domain from disk instead, with `export TUNNEL_DOMAIN=$(sudo cat data/tunnel-domain)`, and prints it with `echo "$TUNNEL_DOMAIN"`.

*Between visits.* On the host, generate your certificate authority (CA) and server certificate with `openssl`. The CA certificate ends up at `data/ca.crt`.

*Second visit: register the CA.* Scroll down to **Certificates** and click **Add certificate**. One option is **Choose file**, which accepts `.pem`, `.crt` and `.cer` files, so `data/ca.crt` can be uploaded as it is. The other is to print the file and paste the text:

```bash
cat data/ca.crt
```

Look at the tunnel's name afterwards. The **Needs certificate** badge beside it disappears once a certificate has been registered.